`anthropic.File()` is a helper in the Anthropic Go SDK that wraps a reader so that an upload to the Claude API carries an explicit file name and content type. It takes three arguments in order: the reader, the file name and the content type. After `client.Files.Upload` succeeds, `fileMetadata.ID` holds the ID of the file.

```go
file, err := os.Open("/path/to/file.json")
if err != nil {
	panic(err)
}
defer file.Close()
fileMetadata, err := client.Files.Upload(context.TODO(), anthropic.FileUploadParams{
	File: anthropic.File(file, "custom-name.json", "application/json"),
})
if err != nil {
	panic(err)
}
fmt.Println(fileMetadata.ID)
```